**Showing an agent a file by ID**

Passing an ID in place of a whole image or document lets any later message point an agent at content that was uploaded earlier. For this to work on your own server, somewhere must exist to keep the files: either a bucket or, for servers on one host, a directory. That location is called the file store. Providing it is what enables the Files API, a preview feature on self-hosted Claude Managed Agents that is otherwise off.